Working code meant for users to copy and adapt, such as template files, configuration files, real-world usage examples and complete scripts that run as written, goes in a Claude Code plugin skill's examples/ directory. Utilities for validation, testing, parsing and automation are kept separately in scripts/, where each should be executable and documented. This division is laid out by the skill-development skill in Anthropic's plugin-dev plugin.